`attested`, `cleared` and `lapsed` are `action` values on the Anthropic Compliance API activity `org_security_control_attestation_updated`, which maps to class 3004 of the Open Cybersecurity Schema Framework (OCSF) 1.6.0. Their `activity_id` values are `1` (Create), `4` (Delete) and `11` (Deactivate), in that order. The formula `class_uid * 100 + activity_id` then yields `type_uid` values of `300401`, `300404` and `300411`.

```json
{
  "class_uid": 3004,
  "activity_id": 1,
  "type_uid": 300401
}
```